If the definition in version control should always win, a conflict error only gets in the way. That is the situation of a pipeline that is the owner of a Claude Managed Agents agent and pushes the checked-in configuration after each merge. Such a pipeline can apply its update unconditionally, accepting that a teammate's concurrent edit may be replaced without notice to the teammate or the pipeline. The way to do so is to call `agents.update()` (`POST /v1/agents/{id}`) and leave out `version`.